A release engineer has to list what changed in Zoom's Video SDK for iOS since her company's last update, and she isn't sure where a trustworthy list comes from.

The SDK Upgrade Workflow in the partner-built Zoom plugin, found in the anthropics/knowledge-work-plugins repository, names one canonical starting point: https://developers.zoom.us/changelog/. From there she filters by product and platform, a combination that the workflow calls a lane. She finds the RSS link for that filtered lane and uses only that feed to collect releases.

If feed discovery is unclear, the workflow gives a fallback. She opens the filtered changelog page, locates the RSS icon or link, and confirms that the feed's entries match the same product/platform lane. The workflow forbids mixing lanes, so entries for another platform would tell her that she doesn't have the right feed.